Claude skills can raise output quality to a level that is difficult to reach through prompting alone. A skill is a package that Claude loads for a matching task, and it can bundle complete reference libraries, validation frameworks, quality standards and proven methodologies. With that expertise built in, Claude produces results that would otherwise take extensive explanation and several rounds of prompting to get.